No API key exists anywhere on the job runner of a bike-share operator, which summarizes dock outages every morning. Even so, after the team configured it for its Google Cloud project, the terminal tool reports a different credential. The runner still carries identity settings from an earlier setup.

Those leftovers are Anthropic's Workload Identity Federation variables. In the `ant` CLI, each outranks the settings for Claude Models on Google Cloud (Anthropic managed), so all five must be unset before `ant` is used on that platform:

```bash
unset ANTHROPIC_FEDERATION_RULE_ID ANTHROPIC_ORGANIZATION_ID \
  ANTHROPIC_SERVICE_ACCOUNT_ID ANTHROPIC_IDENTITY_TOKEN \
  ANTHROPIC_IDENTITY_TOKEN_FILE
ant auth status
```

`ANTHROPIC_API_KEY`, `ANTHROPIC_AUTH_TOKEN` and `ANTHROPIC_PROFILE` take precedence in the same way and need clearing as well. On the latest `ant` (1.43.0 or later), the team should see `Google Cloud` listed as the active credential.